**Matcher for `PostToolUseFailure` in Claude Code**

The `PostToolUseFailure` hook event, which Claude Code fires when a running tool fails, is filtered by tool name. A matcher decides which occurrences of an event reach a handler, and here it is compared with the name of the tool that failed. The accepted matcher values are the same ones that the `PreToolUse` event uses, so no separate set of values needs to be learned.